**Q: Can I build a "customer in good standing" badge from the enforcement fields on user profiles? We're on Claude Platform on AWS, and I figured an empty result means no ban.**

That inference isn't safe there. On Claude Platform on AWS, the enforcement fields of a user profile (the record that represents one of your end customers) don't always report restrictions and bans. A profile whose fields show nothing could still have a restriction or ban that the fields aren't reporting, so a badge driven only by them could be wrong.

The gap also follows the profiles if you create them on Claude Platform on AWS for use with Amazon Bedrock or Claude Models on Google Cloud (Google managed). The guide to managing user profiles on Claude Platform on AWS explains what the fields do show.